**Q: My understanding is that getting ready for Zoom Marketplace review isn't only URLs and screenshots, and that I should be checking how the app behaves too. Correct?**

Correct. The pre-submission checklist in the Marketplace Publishing & ISV Guide, part of the partner-built Zoom plugin in Anthropic's knowledge-work-plugins GitHub repository, includes three functional items alongside the listing items. First, the deauthorization webhook handles cleanup; this is the `app_deauthorized` event, which the guide handles when a customer uninstalls the app. Second, the OAuth flow completes successfully. Third, error handling is user-friendly. Each has a counterpart among the guide's common rejection reasons: missing deauthorization handling, a broken OAuth flow and poor error messages.